Some values in a Terraform configuration stay out of both the state and the plan output. Because no copy is stored, Terraform has no way to tell that such a value was edited, and a new value is sent only when a paired argument ending in `_wo_version` is changed too. Terraform 1.11 is the minimum version for setting them. These are write-only arguments, and the Anthropic Terraform provider uses one, `headers_wo`, on `anthropic_telemetry_destination`.